Owner wildcards, the `"<owner>/*"` form of a `github` marketplace entry in Claude Code v2.1.223 or later, accept the asterisk in one place: it must fill the entire repository-name position, as in `acme-corp/*`. A bare `*`, a wildcard owner such as `*/plugins`, and a partial name such as `acme-corp/tools-*` are all invalid. Claude Code ignores entries like these, which means they match no repository in either `strictKnownMarketplaces` (the marketplace allowlist) or `blockedMarketplaces` (the blocklist).